A dropped video session in a native app can be addressed with a rejoin flow, and campaigns can drive routing to chat or video channels. Agent notes can be kept in an app keyed by engagement, while a CRM can be integrated using Smart Embed events. These are the four Zoom Contact Center builds that the partner-built Zoom plugin for Claude calls high-value use cases in its Contact Center Integration guide.